Every time its Slack token is renewed, a real-estate lead router saves a whole new login record, retyping the server address and client settings. Claude Managed Agents (beta) lets it change the existing record instead. A credential in a vault, the store of logins for MCP tool servers, is rotated in the Anthropic PHP SDK with `$client->beta->vaults->credentials->update`, for example after a token refresh.

```php
$client->beta->vaults->credentials->update(
    $credential->id,
    vaultID: $vault->id,
    auth: [
        'type' => 'mcp_oauth',
        'access_token' => 'xoxp-new-...',
        'expires_at' => '2026-05-15T00:00:00Z',
        'refresh' => ['refresh_token' => 'xoxe-1-new-...'],
    ],
);
```

The credential ID comes first as a positional argument, and `vaultID` follows by name. The `auth` array carries the `mcp_oauth` type and the new access token, expiry and refresh token. It does not repeat `mcp_server_url`, the token endpoint or the client settings.